Three pieces are missing from Amara's checklist. She wants a quiz-show app's question-validation agent to run scripts beside an internal scoring service that has no public address.

A self-hosted sandbox in Claude Managed Agents (beta) fits, since the agent's bash and file tools then run inside her network. She keeps the agent and adds:

1. A `self_hosted` environment, whose ID goes into new sessions and deployments.
2. An environment key, generated in the Claude Console, which the worker authenticates with.
3. A worker, the program she runs to execute tool calls and return their results.

The self-hosted sandboxes quickstart walks through all three.

The second item depends on the platform. On Claude Platform on AWS and Claude Models on Google Cloud (Anthropic managed), the worker uses platform credentials rather than an environment key. On the Google Cloud platform, she would also write the worker herself.